**One tunnel per deployment, right? I was about to click Create tunnel again for our next install.**

Hold off on that button. A further install of an existing Claude Enterprise MCP tunnel reuses the tunnel that you already have. Instead of creating one, the Owner opens the existing tunnel's page in claude.ai and, under **Connect tokens**, clicks **Create connect token**, naming the new token for the install that will use it.

The usual token rules apply: select a lifetime under **Expires in**, copy the token because it's shown once, and record when it expires. Any tunnel client that connects with that token can receive any request for the tunnel. The new install uses the same tunnel ID, domain, and routes, and all installs together run three tunnel clients at most.